`safeguards_storage` is set in the Admin API request that attaches a customer-held bucket to an already linked workspace (one tied to a single customer's user profile) for Enterprise Frontier Safeguards (EFS). That request carries two more duties. It sets `transcripts_storage` to the identical bucket, and it turns off Anthropic Human Review. The platform sends all three settings together in one request.